`recording.trashed`, `recording.deleted` and `recording.recovered` are three Zoom WebSocket events listed in the WebSockets event reference of the Zoom plugin, a partner-built Claude plugin. `recording.trashed` fires when a recording is moved to trash. `recording.deleted` fires when a recording is permanently deleted. `recording.recovered` fires when a recording is restored from trash. Together they cover the removal and restoration of recordings.